**Q: I'm fairly sure of the invoice dates but haven't checked them. That's good enough for the litigation-legal plugin's demand draft, isn't it? And what's the tone question about?**

Fairly sure does not meet the bar. The factual-accuracy item in the pre-draft checklist of the `demand-draft` skill, from Anthropic's claude-for-legal repository, requires every fact in the draft to be verified, not "probably true". The user lists any facts that are not yet verified, and they are flagged inline as `[VERIFY: ___]`. The tone item asks the user to confirm the tone posture recorded in the intake: relationship-preserving, measured or scorched-earth. That choice drives verb choice, framing and consequence language in the letter.